**Asking Claude about donors the way you would ask a coworker**

A question worded as it would be for a colleague is the right style for getting Raiser's Edge NXT information from Claude. When several related needs come up together, such as checking a recent donation and drafting a thank-you note for it, they can go into a single request if that helps. Both practices are tips for using Claude's Blackbaud connector.